**Exercise: fill in the token fields of a higher-limits request**

*Setting: the **Request higher limits** form, opened from the top right of the Rate limits page in the Claude Console, for Claude Models on Google Cloud (Anthropic managed).*

**Problem.** A translation service calls two Claude models. In its busiest minute, the first receives 900,000 input tokens, of which 600,000 are read from the cache, and produces 80,000 output tokens. The second peaks at 150,000 uncached input tokens and 40,000 output tokens. The team expects to spend about $7,499.50 a month. What goes in the form?

**Solution.**

- **Which models?** Select both.
- **Input:** 300,000. Tokens read from the cache are left out, because for most models they don't count toward input-token limits. This behavior is called cache-aware ITPM (input tokens per minute).
- **Output:** 80,000. Both token fields take a per-minute peak. Daily totals don't belong there.
- **What are you building, and why do you need higher limits?** Describe the service and add the second model's 150,000 and 40,000 here, since the numbers under **Peak tokens per minute** apply to each selected model.
- **Expected monthly spend:** 7500. The field takes whole US dollars, and rough estimates are acceptable for the numbers.
- **Contact email:** one address, where Anthropic Support replies.

No field may stay empty.

**Follow-up.** Can a corrected form go out an hour after **Send request**? No: an organization gets one request every 24 hours. The form is unavailable altogether when HIPAA readiness, a zero data retention (ZDR) arrangement, or customer-managed encryption keys (CMEK) are in place. In those cases the page shows **Contact sales** or sending returns an error.